# Design note: what the server keeps for a message thread, and what the client keeps

Message Threads is a beta feature of the Claude Messages API (header `message-threads-2026-08-12`). With it, the API holds a conversation between requests, and the client sends only the messages added since the previous response. This note sets out which state lives on each side.

**On the server.** A thread lives in memory, encrypted under a server-managed key. It is never written to durable storage, and the API deletes it no more than 1 hour after it was last used. The feature is not ZDR eligible, though turning it on leaves your use of other ZDR eligible features unaffected.

**Files.** The thread stores references to files and does not hold their contents. Every file that the conversation uses has to remain available, so cleanup code should not remove a file after its first turn while the conversation continues.

**On the client.** The application keeps a complete copy of the conversation, along with `system` and `tools`. That copy serves two purposes:

1. Recovery. When a continue request returns a 404 with `error_code` `thread_not_found`, the client sends the full conversation in a new request with `"thread": {"type": "create"}`. There is no API for reading a thread back, so the client's copy is what gets replayed.
2. Measurement. Token counting doesn't support threads. To learn how large a threaded conversation has become, count the full conversation together with `system` and `tools`.